**Incident review: the question that Claude never answered**

*What happened.* A tutoring app built on the Claude API added on-demand compaction, a beta feature (header `compact-2026-09-04`) that lets the application pick the moment a conversation gets summarized and trigger it with one request. A student typed "Why does the sign flip when I divide by a negative?" The app attached `"compaction": {"type": "summarize"}` to that same request and waited for an explanation to display. The chat window stayed empty.

*Cause.* We had treated the compaction request as a normal turn that also produced a summary. A compaction request stands apart from the conversation turns. Claude returns a summary in place of a reply, even when the final message is a user question. The response's `content` contained a single `compaction` block, with no reply and no thinking, so the renderer found no answer to show.

*Why nothing flagged it.* The response looked like any other message, with `"type": "message"` and `"role": "assistant"`. The field that identifies a finished compaction is `stop_reason`, whose value was `"compaction"`, and our handler never read it.

*Where the question went.* The API summarizes every message in the request, once, so the student's question was among the summarized messages. On later requests Claude receives the summary in the position that those messages held.

*Fixes.*

1. The handler now branches on `stop_reason` and sends `"compaction"` responses to the history manager instead of the chat window.
2. The history manager removes the summarized messages, places the block first in `messages`, and appends the next turn after it.
3. The app compacts after Claude has replied, so that a pending question goes out in an ordinary request.